If developers see a settings error every time Claude Code starts and can keep working with none of the organization's hooks loaded, one unreadable value may be behind it. With hooks from the Enterprise Admin Console (Claude Code 2.1.336 or later), this is what happens when Claude Code can't read a value in a `PreToolUse` hook. Organizations with a parent organization should put new hooks in a single group's policy first and try them there.